**Q: I run a catering business and most of my inquiries come in after we close. Can Claude for Small Business deal with those overnight?**

Yes, that is the job of the `/speed-to-lead` workflow in Claude for Small Business, Anthropic's set of connectors and ready-to-run workflows for owners. It is a standing workflow that runs on a schedule you set. When an inquiry arrives through your website, email, or chat, Claude qualifies it, drafts a reply offering two real openings from your calendar, and logs the lead to your CRM.

What happens next depends on how much you have handed over. If you have let the workflow run on its own, an evening inquiry can already be booked by the next morning. Otherwise the drafted reply waits for your OK.